A developer may want Claude to control a desktop or a browser while keeping one particular capability disabled. In the Claude API this is handled inside the tool entry itself, through a field called `configs`, which turns off single desktop actions or single browser member tools. The field is available on two toolset entries, each written in the `tools` array without any `name`: `{ "type": "computer_toolset_20260801" }` for computer use and `{ "type": "browser_toolset_20260801" }` for browser use.